Starting in auto mode by default does not fix a session's mode in Claude Code 2.1.326. If settings fail with no stored copy, and policy either fails or requires it, the session moves to Manual mode. When settings do load, the session instead adopts the value an organization manages on the server, its `defaultMode`.